`SKILL.md` files included in `REVIEW.md` for Claude Code's Code Review should state in words any rule that depends on exact punctuation. Code Review, which reviews pull requests, alters characters such as backticks, square brackets, pipes and `@` in an included skill's text before a review reads it. A sample like `items[0]` reaches the review as items(0), so a rule about indexing with square brackets needs a sentence that says "square brackets" next to the sample.